Permitting Claude's requests to one hostname while refusing them to another is done in Claude Tag with per-host rules added to a Bundle. Such a rule lists its hosts and says whether Claude's network requests to them are allowed or blocked; its name is a domain entry. Only Claude Enterprise organizations can manage these rules with the Claude Tag API, a beta whose header value is `experimental-claude-tag-2026-10-21`.